Routing custom Zoom Video SDK commands by kind works when each message carries a `type`. A sender builds the string with `JSON.stringify({ type, data })`, and the receiver runs `JSON.parse` on `payload.text` in a try/catch whose fallback logs the raw text. A switch then picks the action, with a default branch for unrecognized types:

```javascript
function handleCommand(data) {
    switch (data.type) {
        case 'ping':
            console.log('Received ping');
            break;
        case 'transfer':
            console.log('Transfer info:', data);
            break;
        default:
            console.log('Unknown command type:', data.type);
    }
}
```

This pattern comes from `command-channel.md`, the Zoom plugin's Web example in Anthropic's knowledge-work-plugins repository.